**What are the rate limit charts good for?**

*I noticed some rate limit graphs on the Claude Console's Usage page and scrolled right past them. Do they help with any real decision?*

They help with three. The rate limit use visualizations at platform.claude.com/usage can be used to determine when your organization hits peak use, which specific rate limits need to be increased, and how you can increase your caching rate, meaning the percentage of input tokens read from the cache. Because the charts are per model and cover input and output tokens separately, you can tell whether a given model is pressing against its input tokens per minute (ITPM) limit or its output tokens per minute (OTPM) limit.